**To save money on Claude API latency tests, could I measure my current setup once and reuse those numbers in every later comparison?**

Don't. The baseline, your current setup, runs side by side with the candidates in every pass over the eval, and it is never dropped. Shrink the slice of tasks instead. Also begin with whatever makes later runs cheaper, such as caching where input tokens dominate the cost of a run.

If the budget still can't reach a final re-run (the fresh pass that confirms the chosen results), state that at the start. What you can then report is directions with rough sizes: which findings are solid, which are only hints, and what it would cost to settle each one.